**Before I ship: what happens if my Claude Managed Agents agent declares MCP servers and the environment's `limited` network doesn't allow them? Do the calls just fail quietly later?**

The failure comes earlier and is explicit. Creating a session for that agent fails with a 400 error that names the blocked hosts.

Under `limited` networking, the deny-by-default policy, you have two ways to avoid it. Set `allow_mcp_servers: true`, which permits the agent's configured MCP server endpoints and defaults to `false`. Or add each MCP server's domain to `allowed_hosts`:

```json
{
  "networking": {
    "type": "limited",
    "allowed_hosts": ["mcp.example.com"]
  }
}
```

With the second route, every declared server's domain needs a matching entry, and a bare hostname matches only that exact host.